A machine learning engineer is weighing two job offers, one of them from a small team building software for attorneys who handle inventions. He worries that the legal field will offer only routine problems.

The description of the Code w/ Claude 2026 session "Where code meets court: AI at the legal-technical frontier" takes the opposite view for patent law. It says the field holds a wealth of engineering problems at the frontier of what is possible with LLMs (large language models), and it calls patent law "a profession undergoing more radical change than any other".

Both claims are presented as the result of one cause. According to the description, patent law requires researching across millions of documents while comprehending the technical intricacies of novel inventions, two demands that must be met at once. The engineer can watch the session recording on claude.com before deciding.